Two IDs identify the membership to delete when removing a service account from a workspace in the Claude API: the service account's ID and the workspace's ID. They travel in the URL path as the string parameters `service_account_id` and `workspace_id`, in the order `/v1/organizations/service_accounts/{service_account_id}/workspaces/{workspace_id}`. A string header named `anthropic-version` may be added but is optional. These are the inputs of the DELETE endpoint called Remove Workspace From Service Account, which also requires an `org:admin` OAuth access token.